Working code is the condition for finishing a new Claude Agent SDK scaffold, and the test depends on the language. Python code has its imports verified and is checked for basic syntax errors. TypeScript code goes through `npx tsc --noEmit`, and every type error has to be fixed until the check comes back clean. The instruction reads "DO NOT consider the setup complete until the code verifies successfully", and it appears in the implementation steps of the agent-sdk-dev plugin's `/new-sdk-app` command.